**Finding an unknown `projectId` before working with TestDino manual runs**

Sometimes a user asks Claude to list or update manual test runs in TestDino without saying which project is meant, so the `projectId` is missing. The TestDino plugin's `testdino-manual-runs` skill covers this case at the very start of its flow, ahead of any listing, inspecting or updating. When the project identifier is unknown, the skill instructs Claude to begin with one tool:

```text
health
```